**Exercises on preserved thinking, with answers**

Preserved thinking is the Claude feature that determines whether a model can use a thinking block sent back from an earlier turn. All models named here support it.

**1. A history holds two thinking blocks from Claude Fable 5.1. It goes, with a new message, to Claude Opus 5.5. How many earlier blocks are read, and does the call fail?**
None are read, and no error results. Claude Opus 5.5 can't read Claude Fable 5.1's blocks, so it answers without them and adds a block of its own.

**2. The same history returns to Claude Fable 5.1 for the next message. How many earlier blocks are read now?**
Three: its own two, plus the one from Claude Opus 5.5.

**3. What do those answers show about compatibility?**
It can run in one direction only. Each model reads just some other models' blocks, and moving to a more capable model is no guarantee, so check the particular pair before switching.

**4. Which of the blocks in exercise 1 are billed?**
Not the two dropped ones. Billing as input applies to blocks that the model can use and that stay in context.

**5. A developer fixes a typo in the first user message and reorders `tools` before the next request. Is that safe?**
No. The conversation should only grow at the end. `system`, `tools` and earlier messages stay as they were, and assistant turns go back exactly as the API returned them. Otherwise the thinking blocks fail the prefix check and the request can get a 400 error.